**Programmatic queries in the Adobe Customer Journey Analytics plugin**

The Adobe Customer Journey Analytics plugin for Claude lets users query metrics, dimensions and segments programmatically, according to its Claude marketplace listing. The listing gives two uses for these queries. One is integrating cross-channel journey data from Adobe Customer Journey Analytics into AI agents, workflows and applications. The other is building analysis pipelines that match the user's own methodology.